A high school librarian named Denis is preparing a talk for teachers. One colleague insists that Claude keeps a giant archive of everything it ever read and pastes scraps together when asked a question. Denis wants to give Anthropic's own account of how this works.

Anthropic describes it differently. Large language models such as Claude are trained on content such as text, images and multimedia so that they learn patterns and connections between words and content. According to Anthropic, the models do not store text like a database, and they do not simply "mash-up" or "collage" existing content. They identify general patterns in text in order to help people create new content. Once training is finished, the models have no access to the original training data and do not pull from it. Denis can tell his colleagues that, in Anthropic's description, no archive is searched when Claude answers.